An airport-shuttle company wants a wall display that shows its dispatch agent's activity as it happens, plus an end-of-shift report listing everything that occurred. The developer assumed one URL could serve both needs, depending on how long he held the request open.

Claude Managed Agents has a separate endpoint for each:

```
GET /v1/sessions/{id}/events/stream
GET /v1/sessions/{id}/events
```

The first delivers events in real time as Server-Sent Events (SSE). The connection is long-lived, and the server sends periodic heartbeats to keep it alive, which suits the wall display.

The second is a plain paginated GET. It returns immediately and is not a long-poll, meaning it does not hold the request open until something new happens. That fits the report, which reads through the list page by page. Holding it open for live updates will not work.